Signing in to other apps with Claude, which is in beta, gives an app no access to an organization's Claude plan. After a user on a Team or Enterprise plan signs in to an app with their Claude account, that app can't use the plan and can't bill it. The app receives sign-in details such as an ID and, if it asks, the user's name and email address.